Preparing a dataset `adata` for an scvi-tools 1.x model depends on which model will use it. Cell-type labels are passed as `labels_key="cell_type"` to `scvi.model.SCANVI.setup_anndata`, alongside `layer="counts"` and `batch_key="batch"`, for scANVI. Protein expression is passed in `scvi.model.TOTALVI.setup_anndata(adata, layer="counts", protein_expression_obsm_key="protein")` for totalVI. A batch key alone appears in `scvi.model.PEAKVI.setup_anndata(adata, batch_key="batch")` for PeakVI. A counts layer plus a batch key goes to `scvi.model.SCVI.setup_anndata(adata, layer="counts", batch_key="batch")`, followed by `model = scvi.model.SCVI(adata)`, for scVI. Anthropic's Bio-Research plugin lists these per-model methods in `environment_setup.md`.